**`service_account_json` on a `vertex` upstream**

`service_account_json` is an `auth` field for a Claude apps gateway's `vertex` upstream, which targets Google Cloud's Agent Platform. It suits gateways running outside GKE, Cloud Run and GCE. The value is the path to a JSON key file mounted as a secret. Because the field expects a path and not the key contents, the `${file:…}` form, which substitutes a file's contents into `gateway.yaml`, is not involved.

```yaml
upstreams:
  - provider: vertex
    region: us-east5
    project_id: example-prod
    auth: { service_account_json: /secrets/sa.json }
```